**Pre-release audit: where Claude might read too little or skip a step**

Before sharing an Agent Skill, inspect it for two gaps: instructions Claude may not fully read, and checks Claude may pass over.

**Audit 1: follow every link.** Begin at `SKILL.md`, the Skill's main instruction file, and note which files it links. Flag any reference file that can be reached only by way of another reference file:

```markdown
# SKILL.md
See [advanced.md](advanced.md)...

# advanced.md
See [details.md](details.md)...
```

Claude might not read `details.md` in its entirety. With nested references it may preview content using a command like `head -100`, which leaves its information incomplete. Link the flagged file directly from `SKILL.md`.

**Audit 2: look for complex operations written as one paragraph.** Rewrite each as a sequence of distinct steps, with validation as a step of its own. Clear steps prevent Claude from skipping critical validation.

**Audit 3: decide whether the hardest workflows need a checklist.** For a particularly complex workflow, supply a list that Claude copies into its response and checks off while working:

````markdown
Copy this checklist and track your progress:

```
- [ ] Step 1: Analyze the form (run analyze_form.py)
- [ ] Step 2: Create field mapping (edit fields.json)
- [ ] Step 3: Validate mapping (run validate_fields.py)
- [ ] Step 4: Fill the form (run fill_form.py)
- [ ] Step 5: Verify output (run verify_output.py)
```
````

The checked boxes help Claude keep its place, and they show you which steps of the run are complete.